**Blast Radius: what is measured on a long command line**

Blast Radius, the Claude Code mod that previews the effect of risky shell commands, measures only the first risky part of a command line. Its pane displays the command on a single line and cuts it off if it's long. Pressing Proceed, however, runs the whole line as written, including any later risky parts that weren't measured and any text that was cut off from view.